**After our project moved to the new Claude Security, the findings are there, but I can't tell who dismissed them or when they were first found. Did something break?**

Nothing broke; those details weren't part of the move. When a project moved from the earlier version, retired November 23, 2026, its findings came with their status, and dismissed or fixed findings kept their note. The owner, members and sharing came too where possible. Five things weren't copied: scan history, the scan schedule, links to fix pull requests, the date a finding was first found, and who dismissed it. Claude Security is the vulnerability-scanning beta for Claude Enterprise plans.